**Can I delete my tool-handling loop after switching to programmatic tool calling? I figured Anthropic's container fetches the data for me.**

Keep the loop, because your application remains responsible for every tool result. Programmatic tool calling is the Claude API feature in which Claude writes Python that runs in a sandboxed code execution container and calls your tools as functions. When that code reaches a tool function, execution pauses and the API returns a `tool_use` block to you. The script stays paused until you provide the result, and then it carries on.

What changes is the destination of your result: it goes to the running code instead of into the context window. The feature needs the code execution tool at version `code_execution_20260120` or later.